Because AI may hallucinate APIs or features, a person has to review the technical accuracy of AI-assisted skill content. Real-world gotchas also need a human reviewer, since they come out of actual development experience. Both reasons are stated in the "What Requires Human Review" table of CONTRIBUTING.md, the guide for contributors to the partner-built Zoom plugin in the GitHub repository anthropics/knowledge-work-plugins.